**My sweep script loops over every effort level listed for my Claude model, but the highest ones come back as 400s. Is my request broken?**

Look at the `thinking` setting your code sends. On the Claude API, the effort levels a model accepts depend on that setting, and some `thinking` settings reject the top effort levels with a 400 error. A model's list of effort levels alone therefore doesn't tell you which values of `output_config.effort` your particular request can use.

Check the rules for the model and the `thinking` setting together, then limit the loop to levels valid for that pair. Leave `thinking` as your application sends it, since an effort sweep should vary only the effort value.